**Q: When does the math-olympiad plugin switch into "deep mode", and why does it have one?**

Deep mode is the fallback for problems the standard run abstains on. In the Math Olympiad Solver skill, part of the math-olympiad plugin in Anthropic's anthropics/claude-plugins-official repository, the standard workflow is tight-budget: 8 solvers, about 15 minutes, pure reasoning with no tools. When that workflow abstains, meaning it ends without a solution it is confident in, the skill turns to deep mode. Its stated reasoning is that such a problem "may need more time, not more capability." Deep mode therefore lifts the wall-clock pressure and hands the problem to one focused agent.